An analytical chemist in a protein group checks purity by column separation and fragment size on separate instruments. She wants both kinds of separation data in a standard form and must tell colleagues what to export.

The instrument-data-to-allotrope skill, in Anthropic's Bio-Research plugin, lists native parsers in the allotropy library for both techniques, each with a Vendor enum value as its identifier. For chromatography (HPLC, LC) there are three: Waters Empower (`WATERS_EMPOWER`) and Thermo Fisher Chromeleon (`THERMO_FISHER_CHROMELEON`) use .xml, while Agilent ChemStation (`AGILENT_CHEMSTATION`) uses .csv. For electrophoresis there are two, both .csv: Agilent TapeStation (`AGILENT_TAPESTATION`) and PerkinElmer LabChip (`PERKIN_ELMER_LABCHIP`). Her instruction to the team follows from the list: .xml from Empower and Chromeleon, and .csv from ChemStation, TapeStation and LabChip, so that each file matches the type listed for its native parser.